**Why a user can lack Cowork on a ready computer**

A Claude for Government user might sign in to Claude Desktop on a Windows computer that meets all the virtualization requirements and still find no Cowork, the app's agentic workspace. One explanation is a setting attached to the person rather than the machine, so it takes effect wherever they sign in. That setting is **Claude Desktop home**, under Product availability, with the value **Chat only**.